# How to run the commerce-agents repository on AWS

These steps apply to the shopping agent and the merchant agent in Anthropic's Claude Commerce Agents repository (`commerce-agents`).

**1. Choose a Bedrock endpoint.** AWS Bedrock offers two. Mantle speaks the Messages API and takes dateless ids with an `anthropic.` prefix, drawn from Mantle's own lineup (`anthropic.<SERVED_MODEL>`). The Invoke API takes an `<INFERENCE_PROFILE_ID>` from your account's catalog. Profile ids start with a region prefix, and the older ones are dated and end in `-v1:0`.

**2. Point the runtime at Bedrock.** Left alone, each runtime uses the Anthropic API. For the Messages API runtimes, pass `AsyncAnthropicBedrockMantle` or `AsyncAnthropicBedrock` as `client=` on the agent. For the Agent SDK runtimes, set `CLAUDE_CODE_USE_BEDROCK=1` or `CLAUDE_CODE_USE_MANTLE=1` in `options.env`.

**3. Update every model field.** The fields `model`, `memory_model`, and, for the merchant, `analysis_model` all go through the same client. Each model they name must exist on the platform that the client targets, so changing `model` alone is not enough.

**4. Treat Managed Agents separately.** Bedrock has no Managed Agents variant, because Managed Agents runs on Anthropic-operated infrastructure. The repository's deployment guide says that on AWS it is available through Claude Platform on AWS. That platform serves the same `/v1` endpoints, but with AWS authentication, an `anthropic-workspace-id` header, and first-party model ids in place of Bedrock ids. The repository's deploy script sends neither the AWS authentication nor that header, so a deployment taking this route follows the platform's own guide.